**Following screen sharing in a Zoom Video SDK web session**

Whether a share is `'Active'` or `'Inactive'`, and for which `userId`, is reported in the Zoom Video SDK for Web by `active-share-change`. A peer's `'Start'` or `'Stop'` action arrives on `peer-share-state-change`. If sharing is stopped passively, a `PassiveStopShareReason` comes through `passively-stop-share`, and a resized share sends `{width, height, type}` through `share-content-dimension-change`. The partner-built Zoom plugin's web reference calls this group the screen share events.

```typescript
const client = ZoomVideo.createClient();
client.on('active-share-change', ({ state, userId }) => { /* 'Active' | 'Inactive' */ });
client.on('passively-stop-share', (reason) => { /* PassiveStopShareReason */ });
```